**`Code` element in a Claude Code mod**

`Code` is the interface element that a Claude Code mod uses for source text and for changes. It draws either source text in Claude Code's own syntax colors or a diff. The colors come from the user's theme. The VS Code extension is an exception: there, `Code` shows its `source` prop as plain text, with no colors, no line numbers and no diff shading. A JavaScript call that draws two numbered lines:

```javascript
Code({
  language: 'javascript',
  startLine: 1,
  source: "const name = 'mods'\nconsole.log('hello ' + name)",
})
```